**`httpProxyPort` and `socksProxyPort` in the TypeScript Agent SDK**

`httpProxyPort` and `socksProxyPort` are two optional fields of `SandboxNetworkConfig`, the type of the `network` object in the `sandbox` option of `query()` in the TypeScript Agent SDK. `httpProxyPort` sets the HTTP proxy port for network requests, and `socksProxyPort` sets the SOCKS proxy port for network requests. Both take a `number`, and both default to `undefined`.

```typescript
httpProxyPort?: number;
socksProxyPort?: number;
```